Mariam runs operations for a small furniture wholesaler. Each week she asks an AI model how to move order details from one desktop program into another, receives a neat list of steps, and then carries out every click herself. She wants something that does the work instead of explaining it.

Claude's computer use feature fits this need. Computer use lets Claude interact directly with a desktop environment and control a computer the way a human would. Rather than only describing what to do or generating code for someone else to run, Claude performs the task itself.

Mariam would have computer use set up in an isolated environment, separate from her main system, and give Claude specific instructions with clear success criteria. After the run, she should review what Claude did and verify important results manually.